Custom summary `instructions` are off limits when automatic, token-triggered summarization runs on a Claude message thread (an append-only conversation): including them yields a 400 error, as does any request where `pause_after_compaction` is not `true`. Setting your own `trigger` is allowed. These rules define the single form of the beta threshold compaction edit, `compact_20260112`, that threads take, offered on the Claude API, Claude Platform on AWS, and Claude in Microsoft Foundry.